**Q: HubSpot's dashboard for AI video tools: what is it built on, and what keeps it current?**

Oscar Estrada, Senior AI Creative Technologist at HubSpot, built it to track all the AI video tools his team is piloting. The dashboard is a Claude artifact with a JSON file on the back end, which holds an entry for each tool along with the metadata that populates the display. A Claude skill is in charge of updating it periodically with new information pulled from notes, meetings and other web sources. The dashboard also connects users to trainings and workflows. Estrada said Claude Cowork's file system access and sub-agents have been key in keeping the JSON file up to date.